**Q: We'd like agent definitions and session history for Claude Managed Agents to live on our own servers. Is that an option, and can I just switch it on?**

It's an option, but you have to request it. On November 12, 2026, Anthropic launched self-hosted Claude Managed Agents. Your organization runs the whole Managed Agents service on its own infrastructure and stores agents, sessions, and session history there. This goes further than self-hosted sandboxes, since the entire service is yours to run.

Model requests still go to a model provider: the server sends them to the provider that you choose, which is Anthropic by default. To request access, contact your Anthropic account team.